Fifteen seconds is the trigger: once a test, build, or script runs past that point, an application using Claude Opus 5.6 sends a system message asking for faster commands. The cap is one such message per minute, and earlier ones stay in the conversation history rather than being removed. This is the slow-command reminder, intended for tasks with long-running commands, on which Claude Opus 5.6 can use a lot of time.